**Customer use** is the setting that an organization linked in Anthropic's Verification Portal needs for a shared acceptance of the Platform Zero Data Retention terms to cover it. The terms are accepted once, in a linked organization that's on the Claude API. Coverage extends to each linked organization that is set to **Customer use** and isn't HIPAA-ready. When a linked organization is on a cloud platform, ask the Anthropic account team to check the setting.